Adjusting two tools in a Claude Managed Agents (beta) toolset takes two chained calls in Rust, one for each tool config. The permission policy travels separately, inside a default config of type `BetaManagedAgentsAgentToolsetDefaultConfigParams`; with `auto`, the application must be ready to answer paused calls. Both kinds of setting land on the toolset type, `BetaManagedAgentsAgentToolset20260401Params`, via `.add_config(...)` and `.default_config(...)`.

```rust
let defaults = BetaManagedAgentsAgentToolsetDefaultConfigParams::new()
    .permission_policy(BetaManagedAgentsPermissionPolicy::auto());
let toolset = BetaManagedAgentsAgentToolset20260401Params::new()
    .default_config(defaults)
    .add_config(BetaManagedAgentsWebSearchToolConfigParams::new().enabled(false))
    .add_config(BetaManagedAgentsWebFetchToolConfigParams::new().enabled(false));
```